**Where does Claude Code store the list of marketplaces I've added?**

*Q: I added a few plugin marketplaces to Claude Code a while back. Is that list saved in a file somewhere, and does anything depend on it?*

Yes. Claude Code records every plugin marketplace you add in a registry file:

```text
~/.claude/plugins/known_marketplaces.json
```

Some plugin commands depend on that registry, and `claude plugin install` is one example. When Claude Code can't use the file, such a command fails with one of two messages: `Failed to load marketplace configuration` or `Marketplace configuration file is corrupted`. If an install stops with either text, the problem is in `known_marketplaces.json`, so open that file first.